A file finishes saving while Claude zooms in on part of a page. The application reports the completion in the `browser_state` block of that `zoom` result, and the Claude API's browser use tool (`browser_toolset_20260801`) shows Claude the download but no summary of tabs. Text about downloads is rendered on all member results, tab-management results included. It is placed a blank line below the result's text and follows the order of the `state_changes` entries. The tab summary that `zoom` results never receive, and that otherwise follows the download lines, is the `Tab Context` footer.